Zoom's token endpoint, `https://zoom.us/oauth/token`, issues Server-to-Server OAuth access tokens in response to a POST. The Zoom plugin's `build-zoom-rest-api-app` skill shows the request:

```bash
curl -X POST "https://zoom.us/oauth/token" \
  -H "Authorization: Basic $(echo -n 'CLIENT_ID:CLIENT_SECRET' | base64)" \
  -H "Content-Type: application/x-www-form-urlencoded" \
  -d "grant_type=account_credentials&account_id=ACCOUNT_ID"
```

The `Authorization` header carries `Basic` followed by the base64 encoding of `CLIENT_ID:CLIENT_SECRET`. The body is form-encoded, as the `Content-Type` header declares, and it sets `grant_type` to `account_credentials` along with the `account_id`.